A freelance developer has taken on work for a small online shop that runs on Shopify. The owner wants changes to the storefront's theme, and the developer is comfortable with web pages in general but new to the language those themes use. She also wants the markup, styles and scripts to follow consistent conventions, and the pages to work for visitors who rely on assistive tools.

Liquid Skills, a plugin listed in the Claude marketplace, addresses these three needs for Shopify themes. Its listing names Liquid language fundamentals, which fits her gap in the language; CSS/JS/HTML coding standards, which fits her wish for consistent code; and WCAG accessibility patterns, which fits her accessibility goal.

To find it, she opens claude.com/marketplace/plugins/liquid-skills. That page carries an install option and a "View source" link to the plugin's source.